Marisela keeps the software running for a regional furniture wholesaler, and she writes almost everything in Python. She has been asked to expose an outside service's operations as callable tools, and she wants one reference that shows good practice in her language rather than general advice.

Anthropic's anthropics/skills GitHub repository has one. Skills are folders of instructions, scripts and resources that Claude loads dynamically for specialized tasks, and the mcp-builder skill includes the file `skills/mcp-builder/reference/python_mcp_server.md`, titled "Python MCP Server Implementation Guide". It gives Python-specific best practices and examples for implementing MCP (Model Context Protocol) servers with the MCP Python SDK. Its coverage matches her to-do list: server setup, tool registration patterns, input validation with Pydantic, error handling, and complete working examples.